**Q: I've managed firewalls for years, and my usual fix for unwanted bots is dropping their IPs. Any reason not to do that for Anthropic's crawlers?**

There is a good reason: it can undermine the opt-out you're after. Opting out of crawling by ClaudeBot, Claude-User or Claude-SearchBot requires modifying your robots.txt file. Blocking the IP addresses those bots operate from impedes Anthropic's ability to read that file, so the method may not work correctly and may not guarantee an opt-out that lasts.

State your preference in robots.txt in the top-level directory, and do it for each subdomain you want excluded:

```
User-agent: ClaudeBot
Disallow: /
```